STS `GetWebIdentityToken` authenticates with whatever AWS credentials the calling workload already has in its environment. For that reason, a Claude API Workload Identity Federation (WIF) integration built on this AWS API applies equally to Lambda, EC2, ECS, and EKS. Its response is an OIDC (OpenID Connect) token, signed by AWS, that asserts which IAM identity made the call.